To confirm during development that a Swift project can send Claude one prompt and show the answer, run this:

```swift
import FoundationModels
import ClaudeForFoundationModels

let model = ClaudeLanguageModel(
  name: .sonnet5,
  auth: .apiKey(ProcessInfo.processInfo.environment["ANTHROPIC_API_KEY"] ?? "")
)

let session = LanguageModelSession(model: model)
let response = try await session.respond(to: "Plan a 4-day trip to Buenos Aires.")
print(response.content)
```

`respond(to:)` is called with `try await`, and the answer is read from `response.content`. `LanguageModelSession` comes from Apple's Foundation Models framework, while `ClaudeLanguageModel` comes from the beta package Claude for Foundation Models.